Some files that an agent needs are already inside its sandbox, so they do not have to be mounted. For a Claude Managed Agents session on Amazon Bedrock (beta), you point the agent at such a folder or file when creating the session with `POST /anthropic/v1/sessions`. No existence check runs on the location you name, and the agent needs its `read` tool turned on. The `resources` entry that does this has the type `sandbox_path`:

```json
{ "type": "sandbox_path", "path": "/opt/manuals/setup.txt" }
```